Nadia builds firmware and wants her Claude Code hook script to refuse oversized content and say why. She can measure the size already, but she doesn't know how the script should signal the refusal.

The hook-development reference in the plugin-dev toolkit shows one way in its example configuration-driven hook, a script whose limits come from a JSON settings file. When the content is larger than the configured limit, it writes a JSON object with a decision and a reason to stderr and then exits with code 2:

```bash
if [ "$file_size" -gt "$max_file_size" ]; then
  echo '{"decision": "deny", "reason": "File exceeds configured size limit"}' >&2
  exit 2
fi
```

The `>&2` redirect sends the message to stderr, and `exit 2` ends the script. In that example, this block is reached only when `strictMode` is `true`; otherwise the script has already left with `exit 0`.